**Parent and child admin duties for Claude identity providers**

Parent owners and admins in Claude centralized management manage the identity providers (SSO applications and their SCIM directories) and the domains. Child organization admins keep the group-to-role mappings for their own organization. They also choose which identity provider each mapping applies to, and they can see which identity provider each synced group came from. This division applies to multiple identity providers, which is in beta for parent organizations enrolled in centralized management on Enterprise plans and Claude Platform.